**Decision guide: which input is missing from a morning plant pulse run?**

The `morning-plant-pulse` skill in the Claude for Manufacturing plugin (a reference implementation, not actively maintained) assembles an overnight production report and a per-site dashboard. It gives Claude a set response for each input that may be absent. The questions below follow those instructions.

**Is the export folder unavailable?** The export folder holds the scheduled exports from the plant's systems. Without it, the run proceeds connector-only, using whatever connected systems exist, and names every tab that could not be built. A missing tab is never treated as an empty one.

**Is the downtime cost-per-hour unknown?** The report normally prices losses. With no cost-per-hour figure, Claude is to price scrap alone and state that downtime is unpriced.

**Are there no stored day records?** A day record is the record that the chain keeps for each production day, and the week-over-week movers are drawn from these records. If none are available, week-over-week is skipped and the trend panel of the dashboard says there is no history yet.

**Is there no live CMMS connector?** This covers Limble or any other connector to a maintenance system. The skill calls the effect negligible for this chain, because the run is an overnight batch and exports already arrive at the right cadence. Maintenance rows land in the scheduled drop alongside production and planning. The freshness banner then has to name maintenance as an export-sourced input, which keeps readers from taking it as live.

All four answers include a disclosure: the unbuilt tabs are listed, the unpriced downtime is stated, the absent history appears in the trend panel, and the origin of the maintenance data appears in the banner.